**An example Claude Tag prompt for chasing an approval**

Claude Tag can follow a design review from Slack until it is approved. This message, posted in the thread that discusses the review, sets that up:

```text
@Claude every weekday, check the design review discussed in this thread. If it's gone two weekdays with no reviewer reply, nudge them here; when an approval lands, post that it's done. Done means approved, not just commented on.
```

The prompt gives a schedule, a rule for nudging, an action on approval, and a definition of done.